**Which refusal fields depend on how a Claude API request was sent**

Some details of a Claude API refusal appear only under certain request settings. A request that sets `fallbacks` can get back a suggestion of a model to try, offered as a hint with no guarantee that the request is valid for that model. The suggestion is the `recommended_model` field of `stop_details`, and requests without `fallbacks` don't receive it. Using one of the fallback credit betas is what brings two other fields into the same object, named `fallback_credit_token` and `fallback_has_prefill_claim`.